Stage crews rent lights from a company whose availability checks run on a small web-hosted tool server. The developer wants a booking assistant to call those checks, has the server's address, and isn't sure what the assistant's definition must contain.

With Claude Managed Agents, this is an MCP server connection, and it takes two matching entries in one `POST https://api.anthropic.com/v1/agents` request. `mcp_servers` declares the server; an `mcp_toolset` entry in `tools` refers to it by name. One string, here `my-tools`, serves as both the server's `name` and the toolset's `mcp_server_name`.

```bash
curl -X POST https://api.anthropic.com/v1/agents \
  -H "Content-Type: application/json" \
  -H "x-api-key: $ANTHROPIC_API_KEY" \
  -H "anthropic-version: 2026-10-21" \
  -H "anthropic-beta: managed-agents-2026-04-01" \
  -d '{
    "name": "MCP Agent",
    "model": "claude-opus-5-6",
    "mcp_servers": [
      { "type": "url", "name": "my-tools", "url": "https://my-mcp-server.example.com/sse" }
    ],
    "tools": [
      {
        "type": "agent_toolset_20260401",
        "default_config": { "permission_policy": { "type": "auto" } },
        "configs": [
          { "name": "web_fetch", "enabled": false },
          { "name": "web_search", "enabled": false }
        ]
      },
      { "type": "mcp_toolset", "mcp_server_name": "my-tools" }
    ]
  }'
```

The cURL request carries the beta header and no server credentials; those belong in a vault that the session attaches.